Auto mode disregards the picks on an AskUserQuestion card until the user's message comes in, and Claude is told to wait for it, under a change in version 0.3.349 of the Claude Agent SDK for TypeScript. One release earlier, 0.3.348 had held Claude's response for up to 10 seconds in expectation of that message. Both changes applied to answers marked `replied_in_chat`.